**How to Draft the Adverse Events Part of a Protocol with the NIH/FDA Template**

The clinical-trial-protocol skill in Anthropic's anthropics/healthcare GitHub repository includes `FDA-Clinical-Protocol-Template.md`, a suggested format for Phase 2 and 3 trials funded by the National Institutes of Health (NIH) and run under a Food and Drug Administration (FDA) Investigational New Drug or Investigational Device Exemption application. These steps cover its Section 8.3, "Adverse Events and Serious Adverse Events."

1. **Leave the 8.3 heading empty.** No text goes directly under it. Write in the subsections, such as 8.3.1 Definition of Adverse Events (AE) and 8.3.2 Definition of Serious Adverse Events (SAE).
2. **Consider involving the study Medical Monitor.** The template suggests developing this material in consultation with that person.
3. **Weigh risks and population.** Think about the risks of the study intervention and other procedures, and about who is enrolled, for example vulnerable populations such as children.
4. **Read and cite the product literature.** Review and reference the IB, package insert, device labeling, literature and other documents that describe the intervention.
5. **Tailor to the design.** The template's list, which is not exhaustive, includes an investigational new drug or device, washout from a current medication regimen, placebo in a population with a diagnosed disease, the need to pick an appropriate toxicity grading scale, and multiple sites that require centralized safety oversight.
6. **Look beyond the participants.** Adapt the text if the study puts others at risk, such as household or intimate contacts, communities, study clinicians, pharmacists or interventionists. Do the same if the population or design makes reporting of certain events mandatory, for example suspected child abuse or substance abuse.

The skill's README cautions that generated protocols are preliminary, do not constitute official FDA or IRB determination or approval, and require professional consultation.